**How often does self-hosted Claude Managed Agents test its model provider credential? Could I check every second, and can I keep a bad credential from marking the server unready?**

The server checks its inference credential, the one it uses with the provider that handles model calls, every `60s` by default. `health.check_interval` (`CMA_HEALTH__CHECK_INTERVAL`) changes that, but the minimum is `5s`, so every second isn't allowed.

The check feeds the readiness probe. With `health.upstream_affects_readiness` (`CMA_HEALTH__UPSTREAM_AFFECTS_READINESS`) at its default of `true`, the probe answers `503` for as long as the provider rejects the credential. Set it to `false` to stop that:

```yaml
health:
  check_interval: 5s
  upstream_affects_readiness: false
```